The `anthropic.` prefix is part of Claude model IDs on Amazon Bedrock. It goes in front of the model name in the `model` argument, so Claude Opus 5.5 is written `anthropic.claude-opus-5-5`. With `MantleClient`, the Bedrock client of the Anthropic PHP SDK, the argument in a request reads as follows:

```php
model: 'anthropic.claude-opus-5-5'
```